**After I added `attachments` to an assistant turn, the "> Render" toggle on its HTML code block vanished. Bug?**

That is deliberate. The full report viewer for Claude API eval hill-climbing follows a rule of one slot per artifact. Fenced `html`, `svg` and `json` blocks in an assistant turn normally get an inline-render toggle, but the viewer suppresses it for any trace turn that has `attachments`. On a turn like this one, the attachment is the rendered copy:

```json
{"role":"assistant","content":"...","attachments":[{"kind":"html","ref":"v2/out/case_3.html"}]}
```

Put the output in `attachments` once. The response text in `content` then stays as plain source.